An account executive writes a cold email in the morning, an enterprise proposal after lunch and a LinkedIn post in the evening. He worries that a single set of brand rules will make all three sound identical. Tribe AI's Brand Voice plugin for Claude Cowork separates two ideas to avoid that: "Voice stays constant while tone flexes by context." According to its README, three things adapt automatically to the type of content: formality, energy and technical depth. The company's voice stays fixed across the cold email, the proposal and the post, while those three qualities shift. He states the content type in his request:

```
/brand-voice:enforce-voice Draft a cold email to a VP of Sales at a mid-market SaaS company
```